Customers of a small online shop have complained that product pages feel sluggish, and Kwame, its only developer, does not know where the time goes. He wants measurements before he starts rewriting code.

For this kind of work, the Chrome DevTools plugin in the Claude marketplace offers several instruments. It records performance traces and memory snapshots to diagnose bottlenecks, which are the parts of a page that hold everything else back. It runs Lighthouse audits. Its listing also says that it gives actionable performance insights, including CrUX field data. Kwame gets at these by asking Claude to work with his running shop in Chrome. He can request a trace of a slow product page, a memory snapshot or a Lighthouse audit, and then decide what to fix.